A research preview tunnel is an MCP tunnel in claude.ai whose page has one of three signs: a **Beta** badge, the label **Beta token**, or no **Connect tokens** section at all. If your Claude Enterprise organization already has such a tunnel, read the "Upgrading from research preview" guidance before you start replacing its connect token, the credential that the tunnel client reads at startup.